Rolling back is the plan at a ski resort company: the newest build of its lift-schedule plugin has a bug, and a much older version looks attractive because it is labeled `contained` while recent ones read `privileged`.

That label deserves a second look. `reach` is the Plugins API value (Claude Enterprise organizations only) that summarizes how far a version extends on members' machines and beyond. The server normally works it out at the moment the version is stored, applying the rules in force then. An older version's value can therefore understate what it really reaches.

Before rolling back, the developer can download the old files with an Enterprise Admin API key that has `read:plugins`, then look for hooks, monitors, workflows, pre-approved tools, and shell-command syntax directly:

```
GET /v1/organizations/plugins/{plugin_id}/versions/{version}/content
```